A new maintainer is reviewing her first pull request and has been told that anything making life worse for existing users blocks the merge. She wonders whether any such change is ever let through.

In the anthropics/terraform-provider-anthropic repository, REVIEW.md names exactly two kinds of change that match its list of breaking changes and still do not block. One is an error moved from apply to plan. The other is a break that comes with a state migration. Each case has conditions, and the pull request has to show that they hold.

She therefore checks the evidence condition by condition. Where a condition is not met, or is not shown, the change is a break like any other and gets a blocking finding. The same applies to any part of the change that goes further than its case covers.